Priya maintains an internal Model Context Protocol (MCP) client and is reviewing its login code before a release. A colleague sent her a proposal about checking which authorization server answered a sign-in, and she wants to treat it as her checklist.

That proposal is SEP-2468, "Recommend Issuer (iss) Parameter in MCP Auth Responses". It is a Standards Track proposal, created on 2026-03-25, and its status is Final. Final means the text is kept as a historical record of the design as it was accepted. Protocol changes made after finalization do not appear in it.

Priya can read SEP-2468 to understand the design and the reasons behind it. For the requirements that her client must meet today, she should use the current MCP specification and its changelog, which are authoritative.